What kind of grader should score the outputs? Where will the input examples come from? What counts as a "good" result, and which guardrails matter? Anyone measuring a Claude-powered application has to settle questions like these. They are among the key decisions in building an eval, and Claude raises them with a recommended answer for each during the `/claude-api build-eval` interview in the `claude-api` skill.